**I passed along a user message while Claude was mid-task with async tools, and no reply came back. Why?**

Timing is the likely cause. In the Claude API, on models that support async tools, Anthropic recommends an instruction telling Claude to respond to the user, appended to your answer to a `wait` call. If the message arrives while Claude is calling other tools, there's no wait answer to attach it to, and the reply frequently never reaches your application.

When the message isn't urgent, keep it until Claude either calls `wait` and nothing else or ends its turn, then send it. Also be aware that text Claude writes ahead of a `wait` call doesn't always arrive as a `text` block.